**Q: I've heard that the Quality Supervisor plugin writes Qase case IDs into test code. Does it just edit my repository with whatever matches it finds?**

No, a confirmation step comes first. The `linking-test-cases` component links a repository's autotests (automated tests) to Qase test cases by meaning. As the Claude marketplace listing for Quality Supervisor describes it, the component first proposes a mapping between autotests and cases for confirmation.

The IDs that it then writes into the test code are the confirmed case IDs. It writes them in each Qase reporter's own syntax, so the form of the ID in the code depends on which Qase reporter is in use.